# How to Stop Claude from Starting Forks in Claude Code

A fork is a subagent that inherits your whole conversation so far. Fork mode is what allows Claude to start one on its own initiative. It is on by default from Claude Code v2.1.302, and in an interactive terminal session it has been the default from v2.1.232. There are two ways to stop Claude from forking.

## Option 1: deny forks only

Add a deny rule to the permissions in your settings:

```json
{
  "permissions": {
    "deny": ["Agent(fork)"]
  }
}
```

The entry `"Agent(fork)"` under `permissions.deny` stops Claude from starting forks and leaves fork mode itself on.

## Option 2: turn fork mode off

Set `CLAUDE_CODE_FORK_SUBAGENT` to `0`, following Claude Code's steps for letting Claude wait for a subagent.

## Choosing between them

Fork mode has a second effect. As long as it is on, Claude can't wait for a subagent, with `web-fetch` as the one exception. That restriction covers interactive terminal, VS Code, and desktop sessions on your machine. Because the deny rule doesn't switch fork mode off, it isn't the tool for that restriction. Use the deny rule when forks are your only concern, and set the variable to `0` when you also want Claude able to wait for subagents.

## Forking by hand

You can start a fork yourself with `/subtask` followed by a task, whether fork mode is on or off. When agent view is turned off, `/subtask` isn't available and `/fork` starts the forked subagent instead.